**Questions and answers: from configuration entry to forecast request**

These answers concern the C# weather server of the Model Context Protocol (MCP) "Build an MCP server" tutorial and its host, Claude for Desktop.

*How does Claude for Desktop know that the server exists?*
It finds the server under the `mcpServers` key of `claude_desktop_config.json`. On macOS or Linux the entry is:

```json
{
  "mcpServers": {
    "weather": {
      "command": "dotnet",
      "args": ["run", "--project", "/ABSOLUTE/PATH/TO/PROJECT", "--no-build"]
    }
  }
}
```

*What goes in place of the placeholder?*
The absolute path to the C# project.

*Which part names the server, and which part starts it?*
The key, `weather`, is the name. `command` and `args` together describe the launch, so Claude for Desktop runs `dotnet run --project /ABSOLUTE/PATH/TO/PROJECT --no-build`.

*Why would the app show no MCP UI elements?*
Those elements appear only after one or more servers are properly configured.

*How do requests reach the running server?*
They arrive over standard input/output, where the server listens once `dotnet run` has started it.

*How does the forecast tool turn coordinates into a request?*
`GetForecast` receives `latitude` and `longitude` as `double` values and formats them with the invariant culture when it builds the path for the National Weather Service API:

```csharp
var pointUrl = string.Create(CultureInfo.InvariantCulture, $"/points/{latitude},{longitude}");
```

The file that contains the tool includes `using System.Globalization;` among its directives, and the server's `HttpClient` has the base address `https://api.weather.gov`.